The Trustfull connector links Claude to Trustfull, a fraud intelligence platform, and it can work with a custom risk model. Where such a model is configured, Claude can retrieve the model's rules and apply them to Trustfull results. The outcome is an assessment of the risk together with an account of which rules were triggered.